**Q: I've got an MCP server running on my laptop. Do I have to deploy it somewhere before I can try it with the real Claude?**

No. The build-mcp-server skill, from Anthropic's mcp-server-dev plugin, says to test against real Claude by adding your server's URL as a custom connector at Settings → Connectors. When the server is local, the skill says to use a Cloudflare tunnel, so you can test from your own machine through the tunnel instead of deploying first. This test is the first step of the skill's Phase 6, "Test in Claude and publish", and comes before the pre-submission checklist. The skill links to https://claude.com/docs/connectors/building/testing for this step.